For a large refactor, Farah has Claude Code's agent teams switched on so that teammates share the work. She also wants Claude to bundle related commands into scripts, but the session says `it can't be used together with agent teams yet`.

The bundling is Code Mode, an experimental feature in which Claude writes JavaScript that makes several tool calls in one step. Her version can't combine the two.

To keep agent teams on, Farah updates Claude Code to v2.1.326 or later. If she has to stay on her current version, she unsets the agent teams variable instead:

```bash
unset CLAUDE_CODE_EXPERIMENTAL_AGENT_TEAMS
```

After either change she starts a new session. If a teammate's split pane later shows `it doesn't work in background jobs`, the in-process display mode lets teammates run in Code Mode.